**Need to abort a grading loop midway. Managed Agents. What do I send?**

Send a `user.interrupt` event to the session. In Claude Managed Agents (beta), an outcome is the iterate, grade and revise loop started by `user.define_outcome`, and the interrupt pauses it. The outcome is marked `result: "interrupted"` and the session goes `idle`, ready for a new outcome or an ordinary conversational turn.

The `interrupted` result is emitted even if the grader hadn't begun evaluating. In that case `outcome_evaluation_start_id` is an empty string, so check it before using it as a lookup key.

This does not work while the session is paused at its budget (`budget_reached`). There the interrupt is accepted and ignored, and the outcome remains active.